Priya, a product lead at a wealth management company, has been told to "do something with AI agents", and her first draft plan overhauls six departments in one go. Anthropic's financial services guide to building autonomous AI agents advises the opposite: start small. Its sequence has three steps: "Pick one specific pain point, prove the value, then expand." The reason it gives is what it observes among teams that are seeing real results. Those teams, the guide says, aren't trying to transform everything overnight, and they are building confidence with targeted wins. Following that advice, Priya would cut her plan down to a single well-defined problem, show that an agent delivers value there, and extend the work to other departments only after that proof exists.